Hiro has used Claude Code with his personal claude.ai account for weekend robotics projects. His employer has now given him a bearer token for its proxy, and he wonders whether he must sign out or approve something first.

With `ANTHROPIC_AUTH_TOKEN`, no extra step is needed. Once he sets the LLM gateway variables for the Claude Code CLI or the VS Code extension, the token replaces his claude.ai login right away. For the CLI in Bash or Zsh:

```bash
export ANTHROPIC_BASE_URL=https://llm-gateway.example.com
export ANTHROPIC_AUTH_TOKEN=sk-gateway-key
```

Running `/status` confirms which credential source is active. The other variable behaves differently: a key in `ANTHROPIC_API_KEY` has to be approved when `claude` asks for it, and until then interactive sessions and the extension use the login.